An architecture studio ships an in-house Claude Desktop plugin that includes a large template file. After an update, the plugin fails for everyone, and Lina, who maintains it, finds only a stand-in where the template should be.

The template is stored with Git LFS, and that is the cause. For third-party (3P) deployments, Claude Desktop v20.24353.0 (2027-01-05) changed plugins from an organization's Git marketplaces so that files kept in Git LFS arrive only as placeholders, on every computer.

Because her plugin needs the file, Lina commits it without Git LFS. The studio's marketplace is pinned to a commit, so she also updates the pinned commit to one that contains the real file. She then checks the studio's other plugins for files kept in Git LFS that they need.